Mei maintains a tutoring app on the Claude API with Claude Sonnet 5.5. Between requests her code tidies the history: it corrects typos in the student's earlier questions, refreshes the system prompt, and removes tools that seem unneeded. Then it resends Claude's earlier replies, reasoning included.

Those edits conflict with how extended thinking works on Claude Sonnet 5.5. A thinking block, the part of a reply that holds Claude's reasoning, is bound to the conversation prefix that produced it. That prefix consists of the system prompt, the `tools` array and every earlier message. Once any of them changes, a replayed thinking block no longer matches its conversation. Even appending " Thanks!" to an earlier user message creates a mismatch.

Accounts created on or after August 31, 2026 get a 400 error for this by default, and older accounts can opt in. Mei should leave earlier turns, tools and the system prompt as they were.